**Walkthrough: one request to Claude Code, before and after a verification skill**

The Claude Code team's article "Loop engineering: Getting started with loops" (June 30, 2026) uses a like button to illustrate what happens after a prompt.

**The basic sequence**

1. The user asks Claude to create a like button.
2. Claude reads the code, makes the edit and runs the tests.
3. Claude hands back something it believes works.
4. The user checks the work manually and writes the next prompt.

Claude's part is what the team calls the agentic loop: gathering context, taking action, checking the work, repeating if needed, and responding.

**The sequence with a skill**

The team suggests capturing the user's manual steps in a SKILL.md file, so that more of the checking passes to Claude. Its sample skill, `verify-frontend-change`, opens with a rule: "Never report a UI change as complete based on a successful edit alone." It then instructs Claude to verify as a human reviewer would:

1. Start the dev server and load the edited page in the browser.
2. Interact with the change. For a new control such as this button, that means clicking it, confirming the expected state change, and taking before and after screenshots.
3. Confirm that the browser console shows zero new errors or warnings.
4. Run a performance trace and audit Core Web Vitals using the Chrome Devtools MCP.

Should any step fail, the skill directs Claude to fix the issue and rerun from step 1, and not to hand back partially verified work.